**Q: Terse question: duplicate passage in a search tool result for Claude. Can I swap the second copy for "already shown above"?**

Don't. A pointer looks like the cheapest fix, but it carries two risks: the model may search again, which spends another tool call and more tokens, or it may drop facts it needed for the answer.

Restructure the result so no pointer is necessary. Where your tool currently prints one list per sub-query, print each passage a single time, tag it with every query that returned it, and preserve the label the model uses to cite it. Leave search results from earlier turns of the Claude API conversation untouched, and skip the work entirely if repeats make up little of your input tokens.